Nothing happens for a long while, and then every line prints in one burst. That is what a developer sees when testing `createStream` from the Anthropic PHP SDK in a command-line tool that explains server logs with Claude.

The cause is a buffering PSR-18 client, meaning an HTTP client that holds the whole body before returning it. With such a client, the `foreach` loop over the stream yields all events together when the response completes. There are two remedies. Installing Guzzle works because the SDK configures it for streaming when it is the discovered client. Otherwise, pass a streaming-capable PSR-18 client in the `streamingTransporter` request option:

```php
use Anthropic\RequestOptions;
use GuzzleHttp\Client as GuzzleClient;

$myStreamingClient = new GuzzleClient(['stream' => true]);
$client = new Client(
    requestOptions: RequestOptions::with(streamingTransporter: $myStreamingClient),
);
```